`CreateWorkspace` and `UpdateWorkspace` are the IAM actions that authorize attaching a registered customer-managed encryption key (CMEK) to a workspace on Claude Platform on AWS. Attachment counts as a workspace operation, so one of these two `aws-external-anthropic` actions covers it. The principal that performs the attachment must also hold three AWS KMS permissions on that key: `kms:DescribeKey`, `kms:Encrypt`, and `kms:Decrypt`.